Settings > Voice and dictation is the place in Claude for iOS and Claude for Android where a user picks a language for Claude's speech features. From there the user chooses Language under Voice mode, the feature for talking with Claude, or Language under Dictation, the feature for speaking prompts. Anthropic gave these steps in its Claude changelog entry of December 17, 2026.